Granting a pending request for a higher spend limit through the Claude API takes one POST call. The caller puts the request's ID into the path and adds the `approve` segment after it:

```
POST /v1/organizations/spend_limit_increase_requests/{spend_limit_increase_request_id}/approve
```

The operation is meant for requests that are still pending, and the Claude API reference lists it as Approve Spend Limit Increase Request.